Questions about who holds a stock are matched by a group of seven tools in one Claude plugin. Insiders are covered by `get_insider_ownership` and `get_insider_trades`, and institutions by `get_institutional_holdings` and `get_institutional_investors`. Beneficial ownership has the pair `get_beneficial_owners` and `get_beneficial_ownership`, and index funds have `get_index_fund`. The plugin that supplies these tools is Financial Datasets, a U.S. stock market data listing in the Claude marketplace.